**Design note: creating user profiles on Google Cloud (Anthropic managed)**

Our onboarding job registers each new customer with Anthropic's Create User Profile endpoint. We reach Claude through Google Cloud (Anthropic managed), which settles two parts of the design and leaves the third unchanged from a direct Claude API call.

*Address.* The host is `claude.googleapis.com`. The path names the project and the `global` location, continues with `claudeOrganization/invoke`, and ends in `/v1/user_profiles`. The project comes from the variable `ANTHROPIC_GOOGLE_CLOUD_PROJECT`.

*Authentication.* This request does not use an Anthropic API key. The `Authorization` header holds a Google access token, which the shell obtains by running `gcloud auth application-default print-access-token` when the command executes.

*Body and version.* Both match api.anthropic.com, including `anthropic-version: 2026-10-21`, so one payload builder serves either route. It writes `name` and `metadata` as top-level fields and nests what we know about the customer in `external_user_details`: the state of their account with us (`account_status`), their `country` as two uppercase letters, their `entity_type`, the time they opened the account (`onboarded_at`) and our own identifier (`reference_id`). The legacy `user-profiles-2026-03-24` and `user-profiles-2026-08-18` beta headers reject that nested object, so the job sends neither.

```bash
curl https://claude.googleapis.com/v1/projects/$ANTHROPIC_GOOGLE_CLOUD_PROJECT/locations/global/claudeOrganization/invoke/v1/user_profiles \
    -H 'Content-Type: application/json' \
    -H 'anthropic-version: 2026-10-21' \
    -H "Authorization: Bearer $(gcloud auth application-default print-access-token)" \
    -d '{
          "external_user_details": {
            "account_status": "active",
            "country": "US",
            "entity_type": "business",
            "onboarded_at": "2024-11-02T08:15:00Z",
            "reference_id": "user_12345"
          },
          "metadata": {},
          "name": "Example User"
        }'
```